Before approving a new assistant for several hundred marketing staff, an IT director named Osei writes a short brief on how each candidate describes its fitness for a large organization. He wants the exact wording for the Adobe option rather than a colleague's paraphrase.

On its Claude marketplace listing, Adobe CX Enterprise Coworker is described this way: "Built with enterprise governance and context, it delivers trusted assistance at scale." The sentence makes two claims. One concerns how the plugin is built, namely with enterprise governance and context. The other concerns what it delivers, which is trusted assistance at scale. Osei should record both as statements made by the listing about the plugin, which lets marketers and business practitioners use natural language to access insights, analyze customer experiences, and complete marketing tasks across Adobe CX Enterprise.